**Read the rule's audience before asking for a token**

An operator about to mint a JWT for MCP tunnel provisioning on Claude Platform (research preview) should open the Workload Identity Federation rule and note its audience. The request to the host's OIDC identity provider has to name that same audience, because the rule and the token must agree. Registering the issuer and setting the rule's subject are also part of the preparation. Once minted, the JWT is handed to the setup component, which provisions the tunnel, in `ANTHROPIC_IDENTITY_TOKEN`.